A researcher at a farming cooperative wants her Redshift results as comma-separated text she can open in a spreadsheet. The Amazon Redshift Data API supports this, with one condition noted in the redshift plugin of Anthropic's claude-tag-plugins repository. `ResultFormat` on an `ExecuteStatement` request is `JSON` by default and can be set to `CSV`. A statement submitted with `ResultFormat: "CSV"` must be fetched with `GetStatementResultV2`, which takes the same request as `GetStatementResult`: an `Id` and a `NextToken`.

The response's `Records` is an array of text chunks of about 1 MB each, up to 15 MB per page, and there is a top-level `"ResultFormat": "CSV"`:

```json
{
  "Records": [{"CSVRecords": "<csv text>"}],
  "ResultFormat": "CSV",
  "NextToken": "..."
}
```

For a larger export, she passes `NextToken` back to page through the rest.